`authors.yaml` in the Claude Cookbooks repository (anthropics/claude-cookbooks) holds author entries keyed by GitHub username. Each entry has three fields: `name` is the full display name, `website` is a GitHub profile URL or a personal website, and `avatar` defaults to `https://github.com/<username>.png`. The repository's `add-registry` command gives this template for a new author:

```yaml
github-username:
  name: Full Name
  website: https://github.com/github-username
  avatar: https://github.com/github-username.png
```